**Q: We usually drive cost lines off revenue in our models. I assume Anthropic's 3-statement-model skill expects the same and won't accept typed-in numbers there?**

That assumption is right. The formula integrity check in the 3-statement-model skill, from Anthropic's financial-services repository, requires five lines to be driven by percent of revenue with no hardcodes: COGS (cost of goods sold), S&M (sales and marketing), G&A (general and administrative), R&D (research and development) and SBC (stock-based compensation). The check has two other conditions. Formulas must be consistent across the projection years, and the model must contain no #REF!, #DIV/0! or #VALUE! errors.